**Helm and Docker Compose side by side: server certificate renewal for a Claude Enterprise MCP tunnel**

With the setup token or "Your own CA" certificate option, the server certificate of a Claude Enterprise MCP tunnel renews automatically. The two deployment tools differ in who runs that renewal and in how you inspect the result.

| Question | Helm | Docker Compose |
| --- | --- | --- |
| What renews? | The `mcp-tunnel-cert-renew` CronJob | The first host only, on the daily schedule from setup |
| What is your part? | Alert on the CronJob's failed Jobs | Copy each new certificate to any added hosts |
| Where is the certificate? | `tls.crt` in the `mcp-tunnel` secret | `data/tls.crt` in the deployment directory |

On Helm, decode the certificate from the secret and print its end date:

```bash
kubectl -n mcp-tunnel get secret mcp-tunnel -o jsonpath='{.data.tls\.crt}' | base64 -d |
  openssl x509 -noout -enddate
```

If the install has another install name, that name replaces `mcp-tunnel` throughout.

On Docker Compose, go to the install's deployment directory and run this on every host, since added hosts don't renew:

```bash
sudo openssl x509 -in data/tls.crt -noout -enddate
```

The output reads the same way for both tools. Working renewal keeps the date about 30 days away or more. A date that is closer, or already past, means that the certificate expired or didn't renew. A distant date is inconclusive, so look again once it is under 30 days away. Each install of the tunnel stack needs its own check.